**Q: Gate B in k12-check-for-understanding: what's it for?**

Gate B tests the distractors, the intended wrong choices on a multiple-choice item. In this skill from Anthropic's anthropics/k12-teacher-skills repository, it is described as the reverse of Gate A, which confirms that only one choice is defensible. Gate B asks whether the error that each distractor is meant to reveal actually produces that choice. The skill calls a distractor that no described reasoning reaches unpickable. The student it was written for lands on another choice, and the interpretation guide, whose rows link a named error to a choice, has no row waiting for that student. The gate's heading states the goal: "every distractor is a place a student's reasoning lands".